A data analyst named Tomas tests his document Q&A tool by checking whether each reply matches his reference text. Good replies keep failing because they are shorter, longer or phrased differently.

An LLM judge, meaning a model that grades another model's answers, fits this problem. The Claude Cookbook guide "Retrieval augmented generation" (July 2, 2024) uses one in its end-to-end evaluation, giving it each Generated Answer alongside a reference Correct Answer. In the recorded run, Claude 3.5 Sonnet judged answers written by Claude 3 Haiku, and it graded substance rather than wording. It passed a concise answer about the Prompt Generator tool, a reworded answer about a release date, and an API key answer that added Python and TypeScript examples. Each was marked correct on the same two conditions: nothing contradicted the Correct Answer, and no critical information was missing. Current models may produce different results.